The Path column is a field in the campaign calendar shown in the gotchas file of the canva-creator skill, part of Anthropic's small-business plugin. In the file's good example for a calendar mixing social posts and emails, it tags every row with one of two values:

```
Stage 1: Calendar built with Path column.
  - 6 rows tagged Canva (social)
  - 2 rows tagged Text-only (no Canva)
```

The next stage generates exactly 6 Canva designs, one for each social row, and the email rows are not passed to any Canva endpoint.